OAuth credentials for MCP can fail to refresh, and an operator whose agents rely on such credentials needs a way to find out. Claude Managed Agents (beta) reports the failure through a webhook whose name starts with `vault_credential`. The full name to subscribe to is `vault_credential.refresh_failed`, and every delivery of it carries a signature that you should verify.